Priya maintains a shared tracing dashboard for several internal Claude apps. She wants one panel that lists whole agent runs, broken down by model and by whether the app asked for structured output.

For apps that use the Anthropic SDK's Messages tool runner, the loop that sends requests and runs tools, the OpenTelemetry span `anthropic.messages.tool_runner` has three string attributes for this:

- `gen_ai.operation.name` is `invoke_agent`. Tool spans use `execute_tool` instead.
- `gen_ai.request.model` is the model of the loop's first request.
- `gen_ai.output.type` is `json` when the requests set the output format to JSON, and it is absent otherwise.

Priya should label the model column carefully, since it reflects only the first request of the loop. For non-JSON runs, her query must test for a missing `gen_ai.output.type` instead of looking for another value.